**Can my coworkers see the Skill I uploaded to Claude?**

*I uploaded a rough draft of a custom Skill for formatting our meeting notes. It's honestly a mess right now. Does everyone I work with see it already?*

They don't. A custom Skill is a folder of instructions, scripts, and resources that you or your organization create for a particular workflow, and one that you upload to Claude isn't visible to colleagues until you share it. You can keep refining the draft on your own for now. The reverse matters too: when you want your coworkers to use the meeting notes Skill, uploading it is not enough, and you have to share it with them.